**I only changed one old message in a long Claude Fable 5.2 conversation. I assumed that would cost me one thinking block, once. Why does the problem keep showing up?**

The assumption is off in both respects. Claude Fable 5.2 uses preserved thinking, where each `thinking` block's `signature` records every message before the block, along with the `system` prompt and the set of `tools`. An edited message sits before all later blocks, so a single edit invalidates every thinking block after it. The failure also repeats: a stale block fails again on every later Claude API request that replays it. That is how one edit in one conversation can appear as many failures across your request logs.